**Messages are locked while the summary is being handled**

Because a compaction response is about to replace the conversation's messages with a summary, the Anthropic Ruby SDK's beta tool runner (`compact-2026-09-04` beta) refuses message changes while an `#each_message` or `#each_streaming` block is handling it. Params other than `messages` remain editable. In-place edits to the array are no workaround, since they go undetected during a compaction. The two supported routes, which raise `ArgumentError` at that moment, are `runner.params = …` with different `messages` and `#feed_messages`.

```ruby
runner.each_message do |message|
  next if message.stop_reason == :compaction
  runner.feed_messages({role: :user, content: "Be more confident"}) if needed
end
```